**Four misconceptions about Claude Managed Agents**

Each claim below is wrong for Claude Managed Agents (beta), the Anthropic-hosted surface for stateful agents, or for the `claude-api` skill that supports it in Claude Code.

*"Every run creates its own agent and picks a model on the session."* The required flow is Agent (once) → Session (every run). An agent is created one time and referenced by ID. `model`, `system` and `tools` are set on the agent, and a session never holds them.

*"My SDK code works without a beta header, so none is needed."* The `managed-agents-2026-04-01` beta header is required. The SDK adds it for you on all calls under `client.beta.agents.*`, `client.beta.environments.*`, `client.beta.sessions.*` and `client.beta.vaults.*`.

*"The security check needs no setup."* `/claude-api managed-agents-secure`, which compares an agent's settings with the guide "Secure your Managed Agents deployment", has two prerequisites. It reads the agent with the `ant` CLI, so that CLI must already be set up for the agent's workspace. It also needs a current version of Claude Code:

```bash
claude update
```

*"The security report is a pass or fail verdict."* The report has three kinds of content. It lists each setting to change together with the recommended value. It lists questions that only you can answer. It also states what the skill did not read. The subcommand itself changes nothing.